Amara, a research assistant, runs a colleague's Python agent script on a lab machine, and it fails as soon as it tries to connect. The traceback ends in `CLINotFoundError`, which puzzles her because the script appears to be pure Python.

The Python Claude Agent SDK launches the Claude Code CLI, the `claude` command-line program, as a subprocess. When the SDK cannot locate a `claude` executable, the connection attempt fails with `CLINotFoundError`. The error therefore concerns a missing program rather than her prompt.

Amara has three things to check. Claude Code should be installed if it isn't already. If the script sets `ClaudeAgentOptions(cli_path=...)`, that path must lead to the real `claude` executable. If it relies on `PATH`, then `claude --version` has to work in the environment where the script runs.